**I just signed in to Claude Enterprise in Claude Desktop after our company left its cloud provider, and my personal instructions and memory seem to be gone. How do I get them back?**

Open **Settings > Privacy > Import**. **Add instructions** brings over personal instructions that your account doesn't have yet. **Add to memory**, in the same place, brings over memory once your organization's memory settings are on. Don't expect an exact copy from that button: Claude saves what's useful to your memory, in its own words. Added instructions and added memory both go to your account. A word-for-word copy onto the same computer happens only where Anthropic has turned on memory migration for your organization.